**Mapping an unfamiliar warehouse**

A consultant on his first day with a logistics client has access to their Amazon Redshift cluster and no documentation of what it holds.

The Amazon Redshift Data API has four catalog actions for this, listed in the redshift-api skill reference of Anthropic's claude-tag-plugins repository. Each takes the connection fields (the target, authentication and `Database`) plus `MaxResults` and `NextToken` for pagination.

- `ListDatabases` returns `Databases`.
- `ListSchemas` takes `SchemaPattern` and returns `Schemas`.
- `ListTables` takes `SchemaPattern` and `TablePattern` and returns each table's `name`, `schema` and `type`.
- `DescribeTable` takes `Schema` and `Table` and returns `TableName` and a `ColumnList` of ColumnMetadata objects, which describe the columns.

```json
{"ClusterIdentifier": "my-cluster", "Database": "dev", "DbUser": "me", "Schema": "public", "Table": "events"}
```

`DescribeTable` is paginated too. A table with many columns can span pages, so the consultant follows `NextToken` before assuming he has every column.